The webinar "Claude in Microsoft Foundry: control the cost, prove the value," which Anthropic listed for November 12, 2026, was planned in a set order. It was to begin with the choices made on each Claude API call that lower cost. After that, it was to show how Microsoft Foundry and Claude work together so that spend stays visible, predictable, and under the customer's control.